Hana, a research analyst, has built up her personal Claude account over time: custom skills, several Claude Docs and a few connected apps. Her company has a Claude Enterprise organization on the same email address, and she'd like a single account with all of her work in it.

Claude lets someone joining a Team or Enterprise organization use the organization only and choose "Bring what you can." The name is literal, because some things are left behind. Custom skills, Claude Docs and connected apps are examples of what doesn't move. Afterward the personal account closes and will be deleted per Anthropic's data retention practices.

Hana should review what moves before she chooses. She can instead keep both accounts, leaving the personal one active and switching between the two from the account menu.